**`color-ring-*` tokens for MCP Apps**

The `color-ring-*` tokens are a group of color tokens that the host client passes as CSS custom properties to an MCP App, an interactive interface inside a Claude conversation. There are seven: `color-ring-primary`, `color-ring-secondary`, `color-ring-inverse`, `color-ring-info`, `color-ring-danger`, `color-ring-success`, and `color-ring-warning`. The background, text, and border families each offer `tertiary`, `ghost`, and `disabled` variants, but the ring group has none of those three.